Getting to production faster and a streamlined migration to Claude 3.5 Sonnet were the outcomes Finn Bauer credited to Anthropic's prompt improver, a tool that has Claude refine existing prompts. His company had used it to move multiple critical AI workflows to Claude, as Anthropic described in October 2024. Bauer is Co-Founder of Kapa.ai, which turns technical knowledge bases into production-ready AI assistants.